# Usage Endpoint or Cost Endpoint? A Decision Guide for the Claude Admin API

The Claude Usage & Cost Admin API has two main endpoints, and the unit of your question tells you which to call. Questions about tokens go to the Messages Usage API, which returns token-level data with flexible grouping. Questions about dollars go to the Cost API, which returns USD figures broken down by service.

**Choose the Messages Usage API when you ask:**

- How many uncached input, output, cache creation and cache read tokens did we consume?
- Which models, workspaces or API keys account for the traffic?
- How efficiently is our cache working?
- How much are we using server tools?

**Choose the Cost API when you ask:**

- What did each type of service cost?
- How is spending trending across our workspaces?
- What figures should finance put in a report, or charge back to the team that incurred them?

One exception affects the choice. Priority Tier costs use a different billing model and never appear in the cost endpoint. Priority Tier usage can be tracked in the usage endpoint, but its costs cannot.

Some projects need both endpoints. An engineer who sees spending in one workspace climb in the Cost API can turn to the Messages Usage API to check which model or API key is consuming the tokens.

**What both choices require:** either endpoint needs an Admin API key, which you get from the Claude Console and which has the format `sk-ant-admin...`. Keep that key in an environment variable, rotate it on a regular schedule, and never commit it to version control.